The makers of marathon-timing software run two Claude agents, a planner and a code reviewer, and a home-made relay script copies review requests from the first to the second. They want the planner to hand that work over itself.

In a project managed with the `ant apply` CLI command, the coordinating agent declares its helper in the `multiagent` field. With the reviewer defined in `agents/reviewer.md`, `agents/lead.md` reads:

```markdown
---
name: Engineering lead
model: claude-opus-5-6
multiagent:
  type: multiagent_20261001
  subagents:
    type: enabled
    predefined_agents:
      - ./reviewer.md
---

You coordinate engineering work. Delegate code review to the reviewer.
```

The `./reviewer.md` entry is a relative path that stands in for the reviewer's ID, and `ant apply` fills in the real ID after creating the reviewer. The team should check its CLI first: a path in `predefined_agents` needs version 1.40.0 or later, although `ant apply` itself needs only 1.30.0.